Dmitri adjusts the color scheme and editing style of Claude Code through its in-session settings menu. He would like to know where those choices are written so that he can copy them to a new laptop, and he is puzzled that one repository at work seems to overrule a choice he made.

Claude Code 2.1.119 explains both. Since that release, settings changed with the `/config` command, such as theme, editor mode and verbose, persist to `~/.claude/settings.json`. That file is where Dmitri finds his choices.

The same release made these settings participate in project/local/policy override precedence, the ordering that decides which value applies when several levels set the same thing. A value saved through `/config` is thus one input among several. When a repository behaves differently from his saved choice, Dmitri should look at its project, local and policy settings.